**Q: Which command writes the client contact logs in the legal-clinic plugin?**

`/legal-clinic:client-comms-log`. In the Claude for Law School Clinics plugin (`legal-clinic`, part of Anthropic's anthropics/claude-for-legal repository on GitHub), that command both produces the `log.md` files in the `client-comms/` folder and appends to them. Each `log.md` is the running record of one case's client contacts, whether incoming or outgoing, by phone, email, text, letter or in person. The same command that creates a case's log also adds the later entries as new contacts happen:

```
/legal-clinic:client-comms-log
```